**Seeing the files and repositories mounted in a Managed Agents session**

A mounted file and a mounted GitHub repository both appear in the example response for archiving a Claude Managed Agents session (beta). The file, of type `file`, is identified by `file_id` and has the `mount_path` `/uploads/receipt.pdf`. The repository, of type `github_repository`, gives its `url`, the `mount_path` `/workspace/example-repo`, and a `checkout` of `{"name": "main", "type": "branch"}`. Each has an ID starting with `sesrsc_`, and Archive Session returns them in the session's `resources` list.